**Crossword grids that a script can reject**

A puzzle publisher has the Claude API fill crossword grids, and a small program already confirms that every crossing matches and every entry is in the word list. All grids are generated at high effort because a few stubborn ones need it.

That program is a usable failure signal, which opens a cheaper pattern: generate every grid at a low `output_config.effort` setting, run the checker, and re-run only the rejected grids at a higher setting. Effort scales thinking and tool-call depth on models that expose it. The pattern applies when tests, a checker or a validator can flag failures.

Choose it for the saving and do not count on better grids. The calculation should include the cost of running the checker, the failed cheap attempts, and the doubled wall-clock time on each grid that fails first. Validate the result on an eval.